"Treating config as permanent" is a pitfall in a Claude rollout. Organizations should plan to revisit connectors and governance posture (how freely skills and plugins are shared) with usage evidence, because a working proof point de-risks the next approval better than another security review. A companion pitfall is measuring only time saved or login counts. The fix is to consider what ROI on Claude means for the business and define outcome-based measures, including net new work completed and qualitative feedback on use cases, in addition to productivity measurement.